**Document creation with Claude's latest models**

Document creation is an area where Claude's latest models (Claude 4.6 and later models and Claude Haiku 4.5) show strong instruction following. They build presentations, animations and visual documents, and the first attempt is usually usable. For the best results, spell out the design qualities you want:

```text
Create a professional presentation on [topic]. Include thoughtful design elements,
visual hierarchy, and engaging animations where appropriate.
```

Replace `[topic]` with the subject of your presentation.